# How to Collect an Agent's Output Files from a Managed Agents Session

Suppose an agent in Claude Managed Agents (beta) has written a report during a session, and you want it on your machine using only cURL. Files that the agent writes to `/mnt/session/outputs/` are reachable through the `/v1/files` endpoints in two moves: list, then download.

**Step 1: have the session ID ready.** If you did not keep it, list your sessions:

```bash
curl https://api.anthropic.com/v1/sessions \
  -H "Content-Type: application/json" \
  -H "x-api-key: $ANTHROPIC_API_KEY" \
  -H "anthropic-version: 2026-10-21" \
  -H "anthropic-beta: managed-agents-2026-04-01"
```

Adding `/$SESSION_ID` to that URL fetches the details of a single session with the same headers.

**Step 2: list the session's files.** The session ID goes in a query parameter named `scope_id`, and this request includes the Managed Agents beta header:

```bash
curl "https://api.anthropic.com/v1/files?scope_id=$SESSION_ID" \
  -H "x-api-key: $ANTHROPIC_API_KEY" \
  -H "anthropic-version: 2026-10-21" \
  -H "anthropic-beta: managed-agents-2026-04-01"
```

**Step 3: download by file ID.** Set `FILE_ID` to the ID of the file you want and request its `content` path. cURL's `-o` flag names the local file:

```bash
curl "https://api.anthropic.com/v1/files/$FILE_ID/content" \
  -H "x-api-key: $ANTHROPIC_API_KEY" \
  -H "anthropic-version: 2026-10-21" \
  -o downloaded_file.txt
```

The download sends two headers, the API key and the version, while the listing in step 2 sends three. Repeat step 3 once for each file, since every download addresses a single file ID.